**`refresh_connection()` and its names by language**

`refresh_connection()` is the Python refresh function in Anthropic's Linked billing sample (Claude Platform OAuth, beta). TypeScript, Go, Java and PHP call it `refreshConnection()`, and C# calls it `Connections.RefreshConnection()`. When a refresh token must not be sent again, it fails with `RefreshOnHoldError` (`RefreshOnHoldException` in C#, Java and PHP), and every later call for that customer fails too. The stored record keeps two fields that explain the hold:

```python
on_hold: bool = False  # True: the refresh token might have been used
hold_reason: str | None = None  # "lost" or "invalid_grant"
```